A museum curator has no interest in score tables for the Claude-scripted audio guide her contractor is refining. She wants a few paragraphs on what has changed and which prompt is winning, and the contractor has been retyping such notes into emails.

The hillclimb eval report can carry this itself. In its data file, `state.json` (schema v2), the optional `summary` object has a `narrative` field: a model-authored running executive summary in markdown. It is rewritten after every round and finalized as a 4-part summary. A second optional field, `best_variant`, holds the id of the best variant, meaning the best of the versions being compared.

```json
"summary": {
  "narrative": "Round 2 shortened the exhibit intros.",
  "best_variant": "v2"
}
```

Because `narrative` is rewritten each round, the curator reads a current account and not an accumulating log.